**Prompt review: asking Claude Cowork for a sales pipeline review**

A sales rep drafted this prompt for Claude Cowork:

```
Check the health of my pipeline and tell me which deals are at risk.
```

**Comment 1: no rubric.** The draft names no scoring criteria, so the result would be a generic health number. Listing hygiene, a real next step and age in stage hands Cowork the rubric the manager uses, and the score then means something in the meeting.

**Comment 2: no length limit.** Nothing caps the explanation for each deal. The phrase "say why in one line each" keeps the at-risk section easy to scan, so meeting time goes to the deals that need it instead of to reading paragraphs.

**Comment 3: no write-up.** The draft asks only for findings. Requesting a "manager-ready review doc" tells Cowork to write the narrative around the scores as well, which the rep would otherwise type up on Sunday night.

Claude Academy's sample prompt resolves all three comments:

```
Score each open opp in this week's pipeline on stage hygiene, whether there's a real next step, and how long it's sat in stage. Flag the at-risk deals and say why in one line each, then write the manager-ready review doc for our Monday pipeline meeting.
```

**Two optional improvements.** Append "flag anything you're not confident about" so that the reviewer knows which parts of the draft to check first. Also place an example you like in the working folder, the folder Cowork reads from and writes to, and Cowork will match its structure and voice.